**Questions and answers: operation IDs in the Zoom Team Chat API**

An operation ID is the name attached to one method and path in an API. These answers follow the Team Chat reference in the partner-built Zoom plugin, kept in the repository anthropics/knowledge-work-plugins.

**What does `transferSpaceOwner` do?**
It transfers ownership of a shared space. The request is `PATCH /chat/spaces/{spaceId}/owner`.

**Is that the same as making someone an administrator?**
No, administrators have their own path. `promoteSpaceMembers` is `POST /chat/spaces/{spaceId}/admins` and promotes members to administrators. Its counterpart, `demoteSpaceAdmins`, is `DELETE` on the same path and demotes administrators to members.

**Which operations share the path `/chat/legalhold/matters`?**
Two do. `listLegalHoldMatters` uses GET to list legal hold matters, and `addLegalHoldMatter` uses POST to add one.

**How is an existing matter changed or deleted?**
Both actions use `/chat/legalhold/matters/{matterId}`. `updateLegalHoldMatter` is the PATCH request. `deleteLegalHoldMatters` is the DELETE request, and its ID is plural, matching the summary "Delete legal hold matters".

**How do `listLegalHoldFiles` and `downloadLegalHoldFiles` differ?**
Each is a GET request tied to a given matter. The first lists that matter's legal hold files and the second downloads them.

```
GET /chat/legalhold/matters/{matterId}/files             listLegalHoldFiles
GET /chat/legalhold/matters/{matterId}/files/download    downloadLegalHoldFiles
```

**Where do these paths come from?**
The plugin's reference states that its methods and paths are generated from the official Zoom API Hub `paths` object and that the base URL is `https://api.zoom.us/v2`. It also says to check the API Hub operation page for exact scopes before implementation.